**Q: When creating a Zoom meeting for a connected user, `type: 2` means a scheduled meeting, yes? And what else goes in the request?**

Yes, `type: 2` is a scheduled meeting. The SaaS OAuth guide in the partner-built Zoom plugin, in Anthropic's knowledge-work-plugins repository, creates a meeting on a user's behalf by POSTing to `https://api.zoom.us/v2/users/me/meetings`. The body carries `topic`, `type`, `start_time` and `duration`, and the `Authorization` header carries the user's access token as a Bearer token. In the example, `req.zoomToken` holds that access token.

```javascript
const meeting = await axios.post(
  'https://api.zoom.us/v2/users/me/meetings',
  {
    topic: req.body.topic,
    type: 2, // Scheduled meeting
    start_time: req.body.start_time,
    duration: req.body.duration
  },
  {
    headers: { Authorization: `Bearer ${req.zoomToken}` }
  }
);
```